# When does `:admin` add APIs? Zoom Workspace and Zoom Events compared

The partner-built Zoom plugin in the GitHub repository anthropics/knowledge-work-plugins includes a reference of Zoom's classic OAuth scopes (`skills/oauth/references/classic-scopes.md`), drawn from Zoom's developer docs. A scope is a named permission, and the reference pairs each one with a description and its associated APIs. Many scopes have a variant ending in `:admin`, and that suffix affects the API list differently across products.

**Workspace: the list grows.** `workspace:write` is described as "Edit workspace reservation information" and has four APIs: Update workspace settings, Create a reservation, Update a reservation and Delete a reservation. `workspace:write:admin` adds "for the account" to the description and has sixteen. It keeps those four and adds:

- creating, updating and deleting workspaces
- creating, editing and deleting workspace assets
- adding, updating or deleting floor maps
- setting and deleting desk assignments
- Set Workspace Calendar Free/Busy Event
- Check in/out of a reservation

**Zoom Events: the list stays the same.** Access links, attendee actions, basic events, co-editors and email each have a plain scope and an `:admin` scope, and both members of a pair name identical APIs. The basic scopes illustrate this:

| Scope | Description | APIs |
|---|---|---|
| `zoom_events_basic:read` | View your Zoom events | List events, Get an event |
| `zoom_events_basic:read:admin` | View all events information | List events, Get an event |
| `zoom_events_basic:write` | Manage your Zoom events | Create, Update, Delete an event; Event actions |
| `zoom_events_basic:write:admin` | View and manage events information | Create, Update, Delete an event; Event actions |

For the basic Events pairs, the descriptions differ while the APIs match. For Workspace, an operation such as Create a workspace is listed under `workspace:write:admin` and is absent from `workspace:write`.